Rejecting an empty email address and lowercasing a non-empty one is the job of a sample validator in Anthropic's mcp-builder skill. The method `def validate_email(cls, v: str) -> str:` runs `raise ValueError("Email cannot be empty")` if `v.strip()` leaves nothing, and returns `v.lower()` in every other case. Two decorators sit above it, `@field_validator('email')` first and `@classmethod` second. The skill's Python MCP Server Implementation Guide states the rules the example illustrates: Pydantic v2 validators require `@classmethod`, and validator methods must have type hints.